**Q: I keep fixing the model in the Claude Code CLI, and the old one keeps returning along with "There's an issue with the selected model." Why won't my change stick?**

A stale model ID is still set somewhere. The error appears when the configured model name isn't recognized or your account lacks access to it, and Claude Code lets you set a model in more than one place, such as the `/model` command, the `--model` flag and the `ANTHROPIC_MODEL` environment variable. Those places have a priority order.

Go through the places where a model can be set, in priority order, until you find the outdated ID. Remove that stale value so the wrong model stops coming back.